A declaration like `public bool $demo_requested` already states a field's name and type, and the Claude PHP SDK builds the JSON schema for structured outputs from exactly such PHP 8 typed properties, then transforms the result. For a class to be used this way, it must implement `StructuredOutputModel` (in `Anthropic\Lib\Contracts`) and also use `StructuredOutputModelTrait` (in `Anthropic\Lib\Concerns`).

```php
use Anthropic\Lib\Concerns\StructuredOutputModelTrait;
use Anthropic\Lib\Contracts\StructuredOutputModel;

class BugReport implements StructuredOutputModel
{
    use StructuredOutputModelTrait;

    public string $title;
    public bool $reproducible;
}
```